Existing code for a bike-share support bot calls Claude on Amazon Bedrock from an AWS SDK and routes each call through an application inference profile. A city transit operator is the first client to get a dedicated Bedrock project, and the developer plans to add the project ID and change nothing else.

One more change is required. The operator uses Enterprise Frontier Safeguards (EFS), which keeps retained prompts and responses in storage the customer controls and isolates each end customer in a project. A request that names an end customer's project can't use an application inference profile, so the operator's calls have to go without one.

In an AWS SDK, the project ID is passed as `projectIdentifier`. The request also names the user profile linked to that project; if the profile is absent or different, the request fails with a 400 error.